**Postmortem: a spawn script that staged nothing**

*System.* A team runs Claude Managed Agents (beta, header `managed-agents-2026-04-01`) on self-hosted sandboxes, one per session. The command `ant beta:worker poll --on-work` claims work items from the environment's queue and calls the team's spawn script, which receives the work item JSON on standard input and launches a container.

*What happened.* Each session was created with the S3 path of a sales report in its `metadata` field. After the rollout, no report appeared in any sandbox.

*First cause.* The script parsed the work item JSON and looked there for `metadata`. A claimed work item identifies its session by ID, but the session's metadata doesn't travel with it. The script found no path and skipped the download without complaint.

*Second cause.* Once the lookup was repaired, some sessions still began without the report. The script started the download in the background and launched the worker at once, so a tool could run while the copy was unfinished. It also wrote the file outside the directory in which the worker operated.

*Corrections.*

1. The script takes the session ID from the work item and sends `GET /v1/sessions/{session_id}`.
2. It reads the S3 path from `metadata` on the session that comes back.
3. It downloads the report into the working directory.
4. It waits for the download to finish and then starts the worker, so the file is present before any tool runs.

*Scope.* Staging is split between the code that creates a session, which writes the references, and the spawn script or `--on-work` handler, which reads them and places the files. The session-creation code was correct throughout, and every fix landed in the script.